**A teammate says we have to bake our GitHub token into the sandbox, because the Managed Agents guides rule out environment variable credentials for self-hosted sandboxes. We run our own Claude Managed Agents server. Is she right?**

She is quoting the hosted guides, and that restriction describes the hosted service. It does not describe a self-hosted Claude Managed Agents server, which does accept environment variable credentials.

With such a credential, the sandbox holds only a placeholder, and the real secret is put into requests to the hosts that the credential lists. The component that does this is the egress gateway, `cma-egress`, a proxy shipped in the release archive. It is off by default, and your server accepts these credentials only once it is on. Turn the gateway on first, then create the credential.